No purchase order should leave a restaurant's inventory assistant until the head chef says yes. The Go developer has Claude calling a `place_order` tool through the SDK's automatic loop, and orders currently go out as soon as Claude requests them.

This is human-in-the-loop approval, and the recommended design is the manual agentic loop, in which his own code calls the Claude API, runs tools and returns results, and so decides whether a tool runs at all.

Staying on the tool runner (beta) is possible if the gate sits inside the tool's run function. The handler asks the chef first and, on a refusal, returns a "user declined" result instead of executing the order. That pattern works in every SDK. It matters especially in Go, which has no way to take over a call from the runner's loop.